A mining-safety training agent has a lookup tool whose code makes its own call to Claude. The outer request names three backup models, yet the tool's inner call came back declined with no retry.

Server-side fallback, a beta Claude API feature (header `server-side-fallback-2026-07-01`), applies to one request only. The `fallbacks` field on the outer request doesn't extend to model calls made by tools, so the inner call needs its own `fallbacks` field to get retries after a safety-classifier refusal.

The developer should also expect the outer list to stop early at times. Some refusal categories are excluded from server-side fallback. If the requested model or any listed fallback model refuses with one of them, the API returns that refusal and leaves the remaining entries untried.